A contractor named Devon once shipped a reporting screen that worked alone but clashed with the rest of a client's inventory application. For the next job he wants the thinking done before any code gets written.

Anthropic's Feature Development Plugin, found in the `claude-plugins-official` repository, is built around that order of work. It does not jump straight into code. The plugin guides its user through four things: understanding the codebase, asking clarifying questions, designing the architecture and ensuring quality. According to the plugin's README, the result is "better-designed features that integrate seamlessly with your existing code."

To get this sequence, Devon runs the `/feature-dev` command, which launches a guided workflow of 7 distinct phases. The early phases cover discovery, exploration of the existing code, clarifying questions and architecture design.